Administrators of a school-bus routing assistant can set options for a whole remote service and also for single actions. The developer is adding a preview screen that shows the final state of each action, and needs to know which value counts when the settings disagree or are missing.

The assistant reaches its service through the MCP connector, a beta Messages API feature for remote Model Context Protocol (MCP) servers. Its `mcp_toolset` resolves each setting in a fixed order, from highest to lowest:

1. The tool's own entry in `configs`.
2. The set-level `default_config`.
3. System defaults, which are `enabled: true` and `defer_loading: false`.

The preview should look in those three places in that sequence, once for `enabled` and once for `defer_loading` (which withholds a tool's description from the model initially). If `default_config` says `enabled: false` and a tool's `configs` entry says `enabled: true`, the tool is on.